**Q: I figured Excel in the browser and desktop Excel were interchangeable for Claude for M365. Are there size caps that only apply on the web?**

There are two size limits to know for the browser. One request in Excel on the web is limited to 5 MB, so large reads and writes by Claude for M365 can fail there. A workbook opened in a browser can be up to 100 MB, depending on your subscription, and larger files should be opened in Excel on the desktop. The wait is also shorter on the web: for steps such as writing cells, Claude waits 2 minutes on the web and 5 minutes on the desktop.